# Glossary: terms for platforms that offer Enterprise Frontier Safeguards

These entries apply to a company that offers Enterprise Frontier Safeguards (EFS) to its own customers on Claude Platform.

**Access Transparency.** A Compliance API record of the occasions when Anthropic personnel access your data, within the scope of what the feature covers. In the organization that carries your customers' traffic, it turns on one workspace at a time and stays on permanently. A neighboring workspace gets no records unless Access Transparency is already on for the whole organization.

**Current organization.** When some customer traffic includes protected health information (PHI), this is the organization you already use. It keeps carrying the PHI traffic and doesn't get EFS.

**Customer use.** The setting for the second organization described below.

**Onboarding calls.** The user profile calls and eligibility list calls that bring a customer onto EFS. They aren't bound to one workspace. A credential for any workspace works, provided that the workspace belongs to the organization that carries your customers' traffic.

**Second organization.** The home for customer traffic without PHI, used to keep PHI out of EFS. It's set to **Customer use**, and it's a different organization from your internal one. You accept the terms first, then set up EFS and onboard customers in it.

**Verification Portal.** The place to create or link the second organization, if the portal offers an organization for customer use. When it offers none, ask your Anthropic account team.

The entries fit together in a two-organization setup. Because customers are onboarded in the second organization, the credential for their user profile and eligibility list calls is one for a workspace in that organization.